Claude handles messy data, so campaign files can be uploaded as-is for analysis. Mixed formats, inconsistent naming and incomplete fields do not have to be fixed first. A marketer preparing data for Claude does better to put effort into collecting comprehensive information from several channels than into making everything perfectly formatted.